Travelers who would rather not rerun the same flight or hotel search to catch a lower price can hand that job to a plugin in the Claude marketplace. Its listing describes it as watching travel prices on the user's behalf: the user searches flights, hotels and seats, and an alert arrives the moment a price drops. The plugin is called SlickTrip.